Every Friday evening, a museum's small tech team queues a job that cross-checks thousands of catalog records against scanned ledgers. Nobody watches it, and the curator reads the outcome on Monday. The developer choosing a model has read that Claude Fable 5.2 sometimes writes little user-facing text during long runs of tool calls, and wonders whether that rules it out.

It doesn't for this job. Claude Fable 5.2 works well on long-running asynchronous tasks, meaning work that is started and then collected later. For that reason Anthropic recommends the model where nobody needs frequent updates.

Frequent updates matter most in interactive settings. System prompt text and harness reminders can raise their number there, though Claude Fable 5.2 still tends to make several tool calls between updates. For the weekend catalog run, those gaps go unseen.